**When the wizard's lifetime value needs no edit, and when it might**

A tenant that leaves Microsoft Entra's token lifetimes alone can keep the issuer limit exactly as the Claude Console created it for its AKS (Azure Kubernetes Service) pods. Those pods obtain tokens through the `client_credentials` grant, and the default maximum of 90 minutes (the range starts at 60) fits under 7,500 seconds. If Continuous Access Evaluation (CAE) or a token-lifetime policy in the tenant extends the tokens, the limit can prove too short for Claude API federation. The setting in question is `max_jwt_lifetime_seconds`, given the value `7500` by the **Microsoft Entra** tile of the **Connect workload** wizard.